**Q: On my Windows test machine, Claude Code says the variable "has no effect while the Windows registry cannot be read for managed settings". Do I have to restart every time I see this?**

Not necessarily. The notice `has no effect while the Windows registry cannot be read for managed settings` concerns `CLAUDE_CODE_EVEN_MORE_DANGEROUSLY_SKIP_PERMISSIONS`, which in Claude Code v2.1.311 or later lets critical-path `rm` and `rmdir` commands skip the prompt in `bypassPermissions` mode. For now, those removals keep their usual prompt or denial.

If a later read of the registry succeeds, the variable takes effect without a restart. From that point a command like `rm -rf ~` can run without asking, so the machine should be an isolated environment you can afford to lose.